Deepak buys supplies for his family's café in Chandigarh and keeps a close eye on costs. He asks whether an assistant-based shopping tool can check for discounts before he pays and tell him afterwards where his order stands.

Shop by Razorpay, a Claude marketplace listing for shopping at Indian merchants, includes tools for both. Three deal with offers:

```
get_offers
apply_offer
remove_offer
```

Four deal with checkout and orders:

```
get_address
create_checkout
complete_checkout
get_order_status
```

The offer tools cover retrieving offers, applying one and taking one off again. The second group covers getting an address, creating a checkout, completing it, and checking an order's status. According to Razorpay's listing, checkout runs via its hosted checkout pages, which it calls secure. For Deepak's question about discounts, the relevant tools are `get_offers` and `apply_offer`; for tracking, it is `get_order_status`.